**Window size when Claude Code can't identify a pinned model**

The assumed context window for a model ID that Claude Code cannot match changed in v2.1.323. From that version on, the default is 1M tokens, which is too large if the underlying model takes less, so an administrator should set the model's real window in that situation. Earlier versions went with 200K. On one of those older versions, a model that accepts 1M only gets the full window when its pinned ID ends with the `[1m]` suffix.